For automatic pause in self-hosted Claude Managed Agents, where risk detection pauses an agent itself, a session's risk level and age both matter. Risk detection flags risky agent sessions, and a **High risk** session counts toward automatic pause if it was created in the last 24 hours. A dismissed session doesn't count. Only an administrator can turn automatic pause on, and risk detection sends an email when it pauses an agent.